**Q: I want to hook MongoDB Atlas up to an agent on Claude Managed Agents. Do I have to wait for Anthropic to ship an official MongoDB connector first?**

No platform-level MongoDB integration is required. The Claude Cookbook recipe "Fraud Review Agent with MongoDB Atlas and Claude Managed Agents," published June 22, 2026, makes the connection with standard Managed Agents patterns only: custom tools and MCP toolsets. In that Python notebook, Atlas plays three roles for the agent. It is the retrieval engine the agent searches, the graph store it traverses for relationships, and the system of record where its data and decisions live. Claude Managed Agents hosts the agent loop and sandbox on Anthropic's side, and your application supplies the data path to the cluster.